When the workflow runs in a Claude Managed Agents (beta) session are no longer wanted, the client asks the agent to end them. No client event ends a run directly, so the request is written as an ordinary `user.message` telling the agent to stop its runs. Each run that gets stopped then finishes with a `result.type` of `"stopped"`.